**Q: My client parses workflow run errors from Managed Agents. What should it do when an error kind turns up that it has never seen?**

On a `workflow_run.status_ended` event, if the error's `type` is one you don't recognize, rely on the event's `result.type` instead.

The situation is expected. In the beta Claude Managed Agents API, `BetaManagedAgentsWorkflowRunErrorObject` explains why a workflow run did not finish, or why it was not created, and more types may be added. It is a union of five variants, including `BetaManagedAgentsTimeoutWorkflowRunErrorObject`, `BetaManagedAgentsProgramWorkflowRunErrorObject` and `BetaManagedAgentsUnknownWorkflowRunErrorObject`. A client written against those variants should be ready to fall back to `result.type`.